**Adding Python type checking to Claude Code**

A developer who wants type checking and code intelligence for Python inside Claude Code can get both from a Python language server offered in the Claude marketplace. The checker behind that server comes from Microsoft: it is Pyright, a static type checker that the marketplace entry describes as high-performance. The plugin that brings it into Claude Code is named Pyright LSP.